**`match block.type` for mixed Claude responses (Python SDK)**

`match block.type` selects the right field for each content block in a Claude API response. Thinking blocks keep their text in `block.thinking`, tool calls keep their arguments in `block.input`, and ordinary text sits in `block.text`. Here the tool takes one `id` argument:

```python
for block in response.content:
    match block.type:
        case "thinking" if block.thinking:
            print(f"[thinking] {block.thinking}")
        case "tool_use":
            print(f"[tool_use] {block.input['id']}")
        case "text":
            print(f"[text] {block.text}")
```

The guard `if block.thinking` passes over any thinking block that has no text.